**The `model_context_window_exceeded` stop reason**

`model_context_window_exceeded` is a Claude Messages API `stop_reason` value meaning that Claude stopped because it reached the model's context window limit before reaching `max_tokens`. The response is still valid, but the context window limited it, so treat it as truncated. This stop reason lets you request the maximum possible tokens without knowing the exact size of the input. Claude 4.5 and later models can return it, and earlier models need the `model-context-window-exceeded-2025-08-26` beta header.